Trying to save time, a maintenance coordinator copies a freshly generated API secret into the chat and asks Claude to confirm that it looks right.

The custom-connector skill in the Claude for Manufacturing plugin says credentials never enter the conversation: not pasted, not typed, not read back for confirmation. They go into connector settings on the customer's side, through the customer's own secure path.

When someone pastes one anyway, the skill tells Claude to say plainly that it should be rotated, meaning replaced, because it has touched the transcript, and that nothing was done with it. Claude must never repeat any part of it, whether quoted, in code formatting, or inside the rotation instruction. It is referred to only as "the key you pasted." Before sending, Claude is told to check the reply for any run of eight or more of the credential's characters.